The developer of a text adventure game likes how the narrator sounds today and worries that its replies will shift after an upgrade. The game runs on a Claude 4.7 model, and the team is deleting its randomness settings in order to move to Claude API version `2026-10-21`, which returns a 400 error for `temperature`, `top_p` or `top_k`.

Sampling will not change for this game. A `2026-10-21` request uses the defaults of those three sampling parameters, including a `temperature` of 1.0, which matches what a `2023-06-01` request does when it leaves them out. Claude 4.7 and later models already accept only the defaults, so they sample as they did before. The developer removes the parameters and tests against `2026-10-21`. A model that accepts other values, such as Claude Sonnet 4.6, is the case where removing a lowered `temperature` has an effect.